**Three shapes of result that Claude reads from a desktop**

Results from the beta computer toolset (Python and TypeScript SDKs) reach Claude in three shapes. The first is a brief confirmation like `Clicked.`, sometimes with an extra text block, which comes from tools returning nothing or a single line. The second is the string `X={x},Y={y}`, built from the `BetaComputerCursorPositionResult` of `cursor_position`. The third is a single image block, produced when `screenshot` or `zoom` returns a `BetaScreenshotResult`, as in this TypeScript method, where `this.display` is your own object:

```typescript
protected override async screenshot(
  ctx: BetaToolsetCallContext,
  input: BetaComputerScreenshotInput
): Promise<BetaScreenshotResult> {
  return { data: await this.display.pngBase64(), mediaType: "image/png" };
}
```